Priya leads a small data team at a furniture retailer. One morning the sales dashboard looks stale, and she would like to find out what went wrong in her team's Dagster+ deployment and then do something about it, all while talking to Claude.

Dagster+ MCP fits that need. It is a plugin listed in the Claude marketplace at claude.com/marketplace/plugins/dagster-mcp, and its listing sums up its purpose this way: "Investigate issues and take action in your Dagster+ deployment from Claude." The plugin covers both halves of Priya's morning. For the investigation, it gives Claude access to run logs and Insights. For the action, it lets her materialize assets, launch or rerun work, and create alert policies from the conversation. To get it, she uses the "Add to Claude" link on the listing, which opens in a new tab.